# Design note: who controls what Claude Tag can touch

In a Slack channel, Claude Tag works under its own service accounts by default: the Claude app in Slack, the Claude GitHub App on code, and your provisioned service account in other tools. The requester's access isn't used for shared work. Actions through the channel's connections are therefore attributable to Claude Tag, audit stays clean, and least privilege is settled when a tool is connected.

That decision is made on the connection itself. In an access bundle, the package that carries connections, you pick a service or use `Custom connector` for anything with an API. `Edit` then restricts the connection by HTTP method and path.

On Enterprise, a Claude Tag admin can do this work. The role creates, edits, and attaches bundles at organization, workspace, or channel level. It adjusts workspace and channel settings such as instructions and default model, and operates the on/off switches for every channel, a workspace, or a channel. It can set guests to `Restrict` or `Channel only`. Managing channel managers (delegates who set up assigned channels) additionally requires Identity & Access set to `Can manage` in the role.

Some controls remain with Owners even on Enterprise:

| Area | Owner-only control |
|---|---|
| Organization | The on/off switch at the top of the Claude Tag page |
| Who can use it | `Who can tag Claude`, `Allow direct messages` |
| Workspaces | Pairing and disconnecting |
| Channels | Channel name rules and their bundles, `Channels Claude can search` |
| Guests | `Full access` or `Inherit` |